# Decision guide: whether, when, and where to start the Claude for Government Web import

**Is the web app import meant for you?** It is if you used Claude for Government Web (the web app) and now use Claude Desktop connected to Claude for Government. It copies your conversations, projects, and files from the web app into Claude Desktop.

**When should you run it?** Whenever you are ready. You start the import yourself.

**Banner or Settings?** Both routes lead to the same page.

- If the home screen shows the banner **Pick up where you left off in Claude for Government Web**, its **Start import** button takes you to **Import & export** in **Settings**.
- Without the banner, open **Settings**, choose the **Import & export** page, and click **Import…**.

**What if now is a bad time?** Click **Skip for now** or close the banner. It can come back after a few days, and it stops once you have run the import or skipped it a few times. Claude Desktop versions earlier than 2.16120.0 hide it for good after a single skip.

**Which row do you pick in the dialog?** This choice appears in organizations that also allow export and import between computers, on Claude Desktop 6.6395.0 or later, where the dialog opens on **Choose where to import from**.

| Where your data is | Row to use |
|---|---|
| In Claude for Government Web | **From the web** |
| In a zip file from another computer | **From another computer** |